A voice assistant for cyclists reads out route news as Claude's reply arrives piece by piece. Its parser waits for the web search results to trickle in as fragments, and those fragments never come.

Server tools on the Claude API send their events through the ordinary server-sent events (SSE) stream, but the call and the result take different forms. A `server_tool_use` block, which records a call to a tool the API runs, streams the way a client `tool_use` block does when Claude makes the call directly: first `content_block_start`, then a series of `input_json_delta` events. The result block, such as `web_search_tool_result`, has no deltas. It is delivered whole in one `content_block_start` event.

The parser should therefore accumulate deltas for the call and read the result straight from its start event, pairing the two by `tool_use_id`. Individual tools may have event names of their own.